Zero polling workers, reported persistently by the work queue stats of a self-hosted Claude Managed Agents (beta) environment, calls for two checks; apply each one that fits your worker. A worker that authenticates with an environment key needs two variables on its host: `ANTHROPIC_ENVIRONMENT_ID` and `ANTHROPIC_ENVIRONMENT_KEY`. A hand-written worker has to identify itself on its polls, because `workers_polling` includes only workers that send the `Anthropic-Worker-ID` header.